`runDeviceChecks(videoCanvas)` is the async function at the center of the Diagnostic Page Pattern example, which is part of the probe-sdk skill in the Zoom plugin for Claude. Using the Zoom Probe SDK, it works through a fixed sequence. Media permission is requested first, devices are enumerated next, and IDs are then picked for the camera, microphone and speaker. Audio is diagnosed after that, followed by video. When all of these steps have run, the function ends with this statement:

```javascript
return { ok: true, devices: devices.devices, audioResult, videoResult };
```